Buried in a Python string constant are the instructions for a climbing gym's route-description writer, while its tool list sits in a dictionary elsewhere. The developer wants one readable file that teammates can review in a pull request.

Claude Managed Agents, Anthropic's hosted agent service, supports version-controlled definitions. An agent lives in `agents/<name>.md`. The Markdown body is the system prompt, and the YAML frontmatter at the top holds the configuration:

```
---
name: ...
model: ...
tools: ...
mcp_servers: ...
skills: ...
---
You write short, accurate descriptions of climbing routes.
```

The sandbox where the agent's tools execute is not described in that file. It is an environment, reusable across agents, and it has its own definition in `environments/<name>.yaml`. The gym's developer saves `agents/route-writer.md` and `environments/gym.yaml`, then syncs both with the `ant apply` command (`ant` 2.18.0 or newer).